**Standard requests succeed, fast ones fail**

Picture a service whose ordinary calls to `claude-opus-4-7` go through while every call carrying this parameter comes back as an error:

```
speed: "fast"
```

The model was not retired. Claude Opus 4.7 kept serving standard-speed traffic, but it does not drop to standard speed on its own the way Claude Opus 4.6 does. The cause is the removal of fast mode for Claude Opus 4.7 on July 24, 2026. Keeping fast mode meant moving to Claude Opus 5 or Claude Opus 4.8.